**Interface copy: status text for an error at thread restart**

A chat front end for Claude Managed Agents (beta, header `managed-agents-2026-04-01`) needs accurate wording for one async tools case. With async tools, the agent starts scripts that make tool calls, and some calls wait for an answer from the app. An `exhausted` error (a `session.error` whose `retry_status` has the type `exhausted`) from outside a model request can come as the server starts to run a thread again. The idle event that follows determines the text.

| Situation before the error | Idle event | Open scripts | Suggested text |
| --- | --- | --- | --- |
| Thread at `requires_action`, and a call still waits after the app's input | `requires_action` again | Stay open | "Your input hasn't been read yet." |
| The app answered the last waiting call | `retries_exhausted` | All end when the thread next runs | "Unfinished work will be ended when you continue." |
| The server resumed its work on a `running` thread | `retries_exhausted` | All end when the thread next runs | Same as the row above |

The first row needs care because the repeated `requires_action` looks like an ordinary prompt. The user's message or answer sits unread until the thread gets its next input, so the screen shouldn't claim that the agent has acted on it.

In the second and third rows, "everything finished" would be false, because scripts are still open at the idle event. "Approve to continue" would mislead too. The next run ends all of the scripts, including any that wait on the app, and the server closes their calls.

Show this text only when the error actually preceded the idle event. Both values also appear elsewhere. For example, `retries_exhausted` can be a stop's own reason when no script is open.